**Q: A colleague told me Anthropic's example skills for Claude use the Apache license. Is that right?**

Yes, for many of them. The README of Anthropic's anthropics/skills GitHub repository says: "Many skills in this repo are open source (Apache 2.0)." Skills here means folders of instructions, scripts and resources that Claude loads dynamically for specialized tasks. The word to notice is "many," since the statement does not claim that every skill in the repository is under that license. The README separately names the document creation and editing skills in `skills/docx`, `skills/pdf`, `skills/pptx` and `skills/xlsx` and says these are also open source under Apache 2.0.